**`resource.mimeType` on an MCP resource**

`resource.mimeType` holds the MIME type of a resource that a Model Context Protocol (MCP) client has read from a server. A MIME type is a label for the kind of content, such as `application/json` or `text/plain`. Since MCP resources can return different types of content, the client checks this value and parses accordingly. JSON needs parsing, while plain text can be returned as-is. In Python the check reads:

```python
if resource.mimeType == "application/json":
    return json.loads(resource.text)
```